The `<use_parallel_tool_calls>` system prompt for Claude 4 and later models backs its general request for parallel tool calls (several calls in one response) with two concrete cases. The first concerns reading files, where 3 files mean 3 simultaneous calls. The second concerns read-only commands. These are the two sentences, excerpted from the longer prompt:

```text
For example, when reading 3 files, run 3 tool calls in parallel to read all 3 files into context at the same time. When running multiple read-only commands like `ls` or `list_dir`, always run all of the commands in parallel.
```